**Q: What comes back when I create a Managed Agents session on Amazon Bedrock? I need to know what to store.**

The beta `POST /anthropic/v1/sessions` call for Claude Managed Agents on Amazon Bedrock returns a `BetaManagedAgentsBedrockSession` object. Its `type` is `"session"`, and its `id` begins with `sesn_` and is at most 64 characters long, so size your storage column for that.

The object's fields include `agent`, `archived_at`, `budget`, `created_at`, `created_by`, `environment_id`, `metadata`, `outcome_evaluations`, `resource_arn` and `resources`. Expect nulls in some of them. `archived_at` is a date-time string that is null if the session is not archived, and `created_by`, which identifies the caller that created the session, is null when no creator was recorded.